**Q: A service's key works in more than one of our workspaces, yet it's missing whichever workspace I filter by in the Claude Admin API. Bug?**

That is expected behavior for a key scoped to the organization, meaning its `scope` is `{"type": "organization"}` and it can work in several workspaces. Such a key isn't returned under any `workspace_id` filter. The default workspace's ID is no exception: it returns only keys scoped to the default workspace.

Drop the filter in the Python SDK call:

```python
import anthropic

client = anthropic.Anthropic()

for api_key in client.organization.api_keys.list(limit=10):
    print(api_key.id, api_key.name, api_key.scope)
```

With `workspace_id` omitted, `client.organization.api_keys.list` includes every Developer API key that the calling credential can list, organization-scoped keys among them.